# From First Deploy to Public Listing: Stages for a Remote MCP Server

The remote HTTP scaffold reference in Anthropic's `build-mcp-server` skill (in the `mcp-server-dev` plugin) covers deploying a remote streamable-HTTP MCP server, checking it and reaching users. The stages below show one way to arrange that guidance for a developer who wants the quickest route.

**Stage 1: Get a live address.** Cloudflare Workers is the path the skill names as fastest. Two commands produce a live `https://` URL on the free tier. The developer works from a Workers-native scaffold instead of the Express one and follows `deploy-cloudflare-workers.md`.

**Stage 2: Settle the conditional checklist items.** Will browser clients connect? If so, the server needs CORS headers. Does tool use need hints? If so, the server's `instructions` field should carry them, as in the skill's TypeScript example:

```typescript
const server = new McpServer(
  { name: "my-service", version: "0.1.0" },
  { instructions: "Prefer search_items before calling get_item directly — IDs aren't guessable." },
);
```

**Stage 3: Finish authentication.** A server that uses OAuth must have a CIMD or DCR endpoint in place. These are the auth flows the plugin documents, and `auth.md` in the same skill explains them. The checklist item applies only when OAuth is used.

**Stage 4: Reach users.** People can add the deployed server by its URL, with no installation. A developer who also wants it to appear in the public connector directory can turn to the submission guide that Anthropic maintains for that listing.